The text editor tool works with seven models from the Fable and Mythos families on Claude Platform. Three are Fable models: claude-fable-5-2, claude-fable-5-1 and claude-fable-5. Four are Mythos models: claude-mythos-5-2, claude-mythos-5-1, claude-mythos-5 and claude-mythos-preview. The tool is defined by Anthropic and lets Claude view, create and edit text files, while the developer's application executes the commands that the model sends.